**The same three files, uploaded again**

Every time Rosa starts a newsletter draft for her cycling shop, she uploads the product list, the style sheet and last month's issue, then explains once more that the voice is friendly and prices go at the end.

Re-uploading the same files and re-explaining the same rules is the sign that she needs a Project in Claude. A Project is a place for one ongoing piece of work. It holds the files Claude should always have on hand, plus a few lines of instruction such as the brand voice, the format and the things never to forget.

Rosa makes a Project for the newsletter, adds her three files and writes the voice and pricing rules as its instructions. Every conversation she opens inside that Project starts already knowing them, so her first message can be about this month's content.